Game annotations on a chess-analysis site are produced by an agent that calls an engine repeatedly, and the site gives it a token target per game. The developer keeps one table of eligible models for the Claude API and plans to reuse it unchanged for a new deployment on Claude Models on Google Cloud (Google managed).

The token target is a task budget, the beta Messages API setting `output_config.task_budget` (advisory, header `task-budgets-2026-03-13`). The table can be reused after deleting one row. Claude Mythos Preview is listed for task budgets on the Claude API alone.

That model is the sole difference between the Claude API's list of 15 and the 14-model list shared by Claude Models on Google Cloud (Anthropic managed and Google managed) and Microsoft Foundry (hosted on Anthropic). Claude Platform on AWS and Microsoft Foundry (hosted on Azure) do not list Claude Mythos Preview either.